To find out whether eligible customers can link to your Linked billing app on Claude Platform (beta), look for the status **Active**, which marks a live app. An unpublished app reads **Testing**. While Anthropic examines the app or a change, it reads **In review**, and when Anthropic has finished without giving approval, it reads **Not approved**. All four statuses appear on the Claude Console's OAuth apps page.